**Timeline of one Claude message batch, from creation to day 29 (Go)**

This timeline follows a hypothetical batch of 80,000 short classification requests through the Message Batches API, which processes Messages API requests asynchronously.

**Minute 0.** A Go program submits the batch with `client.Messages.Batches.New`. The job fits in one batch provided it also stays within 256 MB, since a batch may hold up to 100,000 requests or 256 MB. The 29-day window for retrieving results begins now, at creation.

**Every 60 seconds afterward.** The program refreshes its view of the batch. `batch.RequestCounts.Processing` shows how many requests are processing, and the loop exits once the status is `anthropic.MessageBatchProcessingStatusEnded`:

```go
for batch.ProcessingStatus != anthropic.MessageBatchProcessingStatusEnded {
    fmt.Println("processing:", batch.RequestCounts.Processing)
    time.Sleep(60 * time.Second)
    batch, err = client.Messages.Batches.Get(ctx, batch.ID, anthropic.MessageBatchGetParams{})
    if err != nil {
        log.Fatal(err)
    }
}
```

**Hour 1.** Most batches have completed by this point.

**Hour 24.** This is the longest that processing can take, so downstream schedules should allow for it. In exchange for the wait, the requests are billed at 50% of standard prices.

**Once processing has ended.** The program opens the output with `client.Messages.Batches.ResultsStreaming(ctx, batch.ID, anthropic.MessageBatchResultsParams{})` and matches each result to its input by `CustomID`, the label given to each request at submission.

**Day 29.** The availability period for results ends. Any output that the application needs beyond this date should already be copied into its own storage.